**Do parallel subagents share a prompt cache automatically if they're all looking at the same context?**

Not when each one builds its own version of the prompt. Prompt caching on the Claude API is a prefix match on the exact bytes of the rendered prompt, so the same underlying context doesn't help if the assembled text differs. N parallel workers that each put together a slightly different prompt over that context write N separate cache entries and read none of each other's.

Picture four analysts working on one earnings report, each opening with its own role description. You pay four cache writes and get no reads among them. Timing matters as well: an entry is readable only after the response that creates it begins streaming, so even identical prefixes sent simultaneously all pay full price.